**Decision guide: what to give `/law-student:case-brief`, and what comes back**

The case-brief skill in the law-student plugin of anthropics/claude-for-legal responds differently depending on what a student supplies and asks for.

*You paste the case text.* The skill extracts holding, rule and reasoning from the text with confidence. In both drill-me mode and explain-to-me mode, it may lift the court's language word for word into the Facts, Holding and Reasoning slots, which it regards as pointing at what the case says and not as doing your writing.

*You give only a case name.* The skill then works from knowledge, which it says is worth a lot less. Claude is told to mark each line it is unsure of with `[UNCERTAIN: specific reason]`, to strongly recommend checking against the actual case before the brief enters your outline, and to say so when it does not know the case well enough. It will not write a full brief from the name alone, even if asked.

*The case has famous but contested interpretations.* Claude is told to give the majority reading and attach `[VERIFY: check your casebook and professor's framing]`.

*You ask, "Summarize this case for me."* The request is refused, because the brief exists for remembering and remembering requires writing.

*You have read the case and are stuck on phrasing.* This is the single exception, and it needs an explicit override, such as "I've read it three times, I'm stuck on phrasing the holding, just give me a starter sentence so I can rewrite it." Claude then writes a minimal starter carrying `[VERIFY]` flags and prompts you to rewrite it in your own words before it goes into an outline.